The developer of a photo-archive manager is writing several Agent Skills, which are folders of `SKILL.md` instructions and scripts for Claude. One renames thousands of images, one deletes duplicates, and one enforces a tangled set of tagging rules. The question is which of these deserve a checkpoint between deciding and acting.

Agent Skills authoring has a pattern for this, plan-validate-execute, in which Claude produces a structured plan that a script validates before execution. It is recommended in four circumstances: batch operations, destructive changes, complex validation rules, and high-stakes operations. All three of the archive's Skills qualify. The mass rename is a batch operation, deleting duplicates is destructive, and the tagging job involves complex validation rules. Each Skill should follow the sequence analyze, create plan file, validate plan, execute, verify, so that errors are caught before the image files change.